**Q: Deadline crunch. Can I flip a customer to EFS eligible today and pull the supporting records together next sprint?**

No, the work comes before the mark. In Enterprise Frontier Safeguards (EFS) onboarding, marking a customer's user profile makes two statements to Anthropic: that your platform established the customer's eligibility the way the EFS terms require, and that you hold the required records. If the records don't exist yet, the second statement is false at the moment you mark.

Anthropic might audit those records, so have them in hand first. Finish the eligibility check, make sure you hold the records, and then mark the profile in the Claude Console or through the API.